When the Model Context Protocol (MCP) project needs something concrete built, such as a Specification Enhancement Proposal (SEP) or a reference implementation, or needs an endorsed project like the Inspector, the Registry or an SDK to be stewarded, the job belongs to a working group. This kind of group, of which Transports is an example, is headed by Leads. Its duration is tied to its deliverables: it runs until they are complete.